# Troubleshooting Claude Code: behavior from the late March 2026 releases

**The terminal interface is partly blank after Cmd+K.** Press `Ctrl+L`. Claude Code 2.1.83 (March 25, 2026) made this key clear the screen and force a full redraw for this case. To erase typed text, that release pointed to `Ctrl+U` or double-Esc.

**The VS Code spinner is red and says "Not responding".** Version 2.1.83 introduced this state in the VS Code extension, and it appeared once the backend had not responded for 60 seconds. The same release gave the extension a rewind picker that could be navigated by keyboard, opened with Esc twice or `/rewind`.

**A response is truncated after streaming failed.** Check the version with `claude --version`. The non-streaming fallback is the request that Claude Code makes when streaming fails. Before 2.1.83 it had a 21k token cap and a 120s timeout, and 2.1.83 raised these to 64k and 300s (local) to make truncation less likely. That version also added the `CLAUDE_CODE_DISABLE_NONSTREAMING_FALLBACK` environment variable, which disabled the fallback.

**The "clear context" option is missing in plan mode.** Version 2.1.81 (March 20, 2026) hid it by default. This setting restored it:

```json
"showClearContextOnPlanAccept": true
```

**A resumed session switched to a worktree.** This was intended from 2.1.81: resuming a session that had been in a worktree switched back to that worktree.

**A plugin changed between runs.** Also in 2.1.81, ref-tracked plugins began to re-clone on every load so that they picked up upstream changes.